A developer maintains an internal script that calls the Compliance API in Claude for Government. One morning its requests are refused, although the key it uses still appears in the list of keys. A listed key does not show that the API is available. The **Compliance API** setting on the admin portal's **Config** page controls availability, and it is on by default. When it is off, requests are refused and existing keys stay listed so they can be revoked.

The developer's organization owner can view the setting but not change it, because it is read-only for organization owners. Only tenant administrators can change it. If the API should be available, a tenant administrator turns the setting on. If it was turned off on purpose, the listed keys can be revoked.